In a spreadsheet named "wording experiments", the developer of a customer-review reply tool for restaurants logs each phrasing that she tries by hand, with a stopwatch time beside it. The tool calls the Claude API. Its model and effort level were decided weeks ago, and the repository has an eval, a quality test that she can run.

Her situation matches `/claude-api hillclimb` with the goal "Cut latency". The subcommand tries different prompt wordings against the project's eval, so candidates are checked for quality instead of judged by eye. It fits at exactly this stage, when the model and effort are settled and prompt wording is the remaining work.

A runnable eval is required. A project without one handles that gap first: `/claude-api build-eval` is the offered route, and until an eval exists no wording counts as a win and timings are labeled "quality not checked".